Last spring a developer at a dental-supply wholesaler started printing monthly counts of the access events that Anthropic reports, hoping a shrinking total would expose a deletion. A count misses an edited event, and it misses one event swapped for another.

Claude Platform has a tool for this: the transparency log, a beta part of Access Transparency, which is available to eligible customers. Anthropic keeps one log per organization. It is an append-only, cryptographically signed Merkle tree (a tree of hashes whose root commits to every entry) of `anthropic_access` and `cmek_preserve` events.

The developer reads the log through the Compliance API, saves a signed checkpoint stating the log's size and root hash, and later checks proofs against it. The check shows cryptographically that no event was removed or altered after being committed. It does not show that every access was recorded.